**Troubleshooting: Prometheus shows a developer's old groups (Claude apps gateway)**

**Symptom.** A developer was moved to another group, but Prometheus still attributes their Claude Code usage to the previous groups. The developer is signed in through the Claude apps gateway and has kept a terminal session open.

**Background.** Terminal sessions record `user.groups` twice: once on the OTLP resource, which describes the session as a whole, and again on each metric data point and event. After a group change, data points and events for usage following the next silent refresh carry the new groups. The resource holds the old groups until the developer restarts Claude Code. Queries should therefore group by the attribute on the data point or event.

**Cause.** The OpenTelemetry Collector's Prometheus remote write exporter has `resource_to_telemetry_conversion` turned on. With that option, the exporter overwrites each data point's `user.groups` with the resource's value, so all data points show the old groups.

**Fix.** Delete the attribute from the resource before it reaches that exporter, using a `resource` processor in the Collector configuration:

```yaml
processors:
  resource/drop-user-groups:
    attributes:
      - key: user.groups
        action: delete
```

The processor acts only in pipelines that list it, so add `resource/drop-user-groups` to the metrics pipeline's `processors`. Each series then carries the `user_groups` label from its own data point.

**What doesn't work.** Overriding `user.groups` through `telemetry.resource_attributes` in `gateway.yaml` fails. Names beginning with `user.`, `enduser.`, or `identity.` are reserved in any letter case, along with names such as `service.name` and `os.type`. The gateway refuses to start on a reserved label and names it in the error.